The AI Fluency Index (Anthropic, February 2026) drew one conclusion from two stability findings about Claude.ai conversations: behavior rates held steady across the days of January 20–26, 2026, and across six languages. Anthropic took these results together to suggest that the patterns reflected consistent habits in how people engage with AI, rather than artifacts of timing, day of week, or linguistic and cultural context.